Omar equips a research group with tools in Claude Desktop: a hosted internal service, a helper program on each workstation, and web search. One response from a bootstrap server, the HTTPS endpoint that returns each user's configuration, can carry them all. Its `managedMcpServers` entries are not restricted by transport, so remote `http` or `sse` servers, local `stdio` commands, and the built-in `microsoft365` and `websearch` connectors are all deliverable. A remote entry looks like this:

```json
{ "name": "internal-tools", "url": "https://mcp.example.corp/sse", "transport": "sse" }
```

A `stdio` entry names a command that runs on the device, so a bootstrap response can start local processes. Claude Desktop still drops entries whose server URL or OAuth authorization-server URL is loopback or non-HTTPS. If a tool goes missing, the desktop log records which keys were dropped and why.